**Account and runtime variables in the Long-Horizon Coding Agent demo**

`AWS_REGION`, `AGENTCORE_AGENT_ID`, `AWS_ACCOUNT_ID` and `APP_CDK_STACK_NAME` are GitHub repository variables set in the deployment checklist of Anthropic's archived Long-Horizon Coding Agent demo (LEARNINGS.md). Each holds one value specific to the deployment:

- `AWS_REGION`: the target region, used by all 5 workflows
- `AGENTCORE_AGENT_ID`: the AgentCore runtime ID
- `AWS_ACCOUNT_ID`: the 12-digit AWS account number
- `APP_CDK_STACK_NAME`: the CDK stack name for the generated app